**Limiting needless validation and helpers in Claude's code**

Error handling for impossible cases and utilities used only once are forms of overengineering, a tendency of Claude Opus 4.5 and Claude Opus 4.6. A prompt can direct Claude to rely on internal code and framework guarantees, to validate only at system boundaries (user input and external APIs), and to skip fallbacks for situations that cannot occur. It can also forbid helpers for one-time operations and designs aimed at hypothetical future requirements. Anthropic's sample prompt for keeping solutions minimal labels these two instructions Defensive coding and Abstractions.